Color contrast, screen reader and keyboard navigation checks are three tests that an interface built with AI should pass. A builder following Claude Academy's "AI Fluency for Builders" course asks whether the rebuilt clinic app from the course exercise gets through them. The lesson "Discernment for user experience" groups the three checks into a single evaluation criterion, which it names Accessibility.